**Where the 32 settings came from**

Thirty-two settings, 154 tasks and three rounds describe the size of one published Claude API latency experiment. The 32 is eight times four. Opus 5.5 with fast mode and Sonnet 5.5 each ran at every effort, and Haiku 5.5 ran at medium and high, making eight. Toggling prefetch and bigger pages independently made four. An accuracy of 90.4% against a 95% bar kept Haiku 5.5 at low effort out, since changing the loop couldn't recover that much. This is the multivariate test in the Claude Cookbook's latency optimization guide (November 2, 2026).